**Q: What's the Claude API call for removing a telemetry destination from my organization?**

Send a `DELETE` request to `/v1/organizations/telemetry_destinations/{destination_id}`. The endpoint is named Delete a Telemetry Destination, and it sits among the Claude API's beta organization endpoints. A telemetry destination is a place the API sends spans to for the workspaces it covers.

```
DELETE /v1/organizations/telemetry_destinations/{destination_id}
```

One call removes two things: the destination itself and its workspace list. Replace `{destination_id}` with the destination's ID, which looks like `tdst_...`. Check the ID before you send the request, because a deleted destination can't be read, listed, or restored afterward.